Ken manages a Slack channel for interns, and he wants @Claude to be able to do less there than it does elsewhere in the company. His plan is to attach a smaller bundle of settings to the channel and let it replace the company-wide one.

The plan will not work. These bundles are identity profiles, the named, reusable bundles of policy that are bound to the organization, a workspace agent scope, or a channel agent scope. The `config-guide` skill of the claude-tag-troubleshoot plugin says that profiles only add capabilities. Binding a profile to a channel agent scope cannot remove something that an org-level profile already granted. The reason is that every profile bound to any scope in the resolution chain is applied additively at session start. A session in Ken's channel keeps the org-level grants and gains whatever his channel profile adds.